Two tickets sit in the backlog of a debate-practice app. One says that slow replies can't be traced beyond hand-written log lines. The other says that declined requests leave the student with a dead end.

Claude Models on Google Cloud (Anthropic managed) has features for both. For the first ticket, it supports OpenTelemetry, with API tracing and SDK tracing, and it supports SDK middleware. For the second, it supports streaming refusals and classifier refusals. None of these is marked beta, and neither is data residency, which is also supported.

The three options under classifier refusals are in beta: client-side fallback, server-side fallback and fallback credit. Enterprise Frontier Safeguards is in beta too, including Enterprise Frontier Safeguards for customer traffic and the Safety Cases API.

Model support for each is given in the **Availability** section of the feature's page.